Hana is setting up a nightly job that reports which add-ons her university's staff have built for Claude. She has access to several kinds of keys and does not know which one the job should carry.

The job will call the List Plugins endpoint of the Claude API, `GET /v1/organizations/plugins`, which accepts three combinations of key and scope (a scope is a permission attached to a key):

- an Admin API key with the `read:plugins` scope
- an Admin API key with the `read:org_audit` scope
- a Compliance Access Key with the `read:compliance_org_data` scope

The third option has a condition: `read:compliance_org_data` is accepted only while the Compliance API is enabled. If Hana's organization does not have it enabled, she needs one of the two Admin API key options. The Plugins API serves only Claude Enterprise organizations, and excludes Claude Platform (Claude Console) organizations and those with HIPAA readiness enabled.